**Side by Side: An Environment and an Agent in the Anthropic Terraform Provider**

The quickstart for the Anthropic Terraform provider (beta) creates two Claude Managed Agents resources, an environment named `sandbox` and an agent named `assistant`. They share some rules and differ in others.

| | `anthropic_beta_environment` | `anthropic_beta_agent` |
|---|---|---|
| Role | Isolated cloud container where the agent's tools run | Bundle of model, system prompt and tools |
| Deletion protection | On by default | On by default |
| Result of `terraform destroy` | Deleted | Archived |

**The environment sets the network boundary.** With the settings below, it can reach package registries and code hosts only.

```hcl
resource "anthropic_beta_environment" "sandbox" {
  name = "quickstart"

  config = {
    cloud = {
      networking = {
        limited = {
          allow_package_managers = true
        }
      }
    }
  }
}
```

**The agent accumulates versions.** Any change to it publishes another version on the server, and its exported `version` attribute supports pinning to one of them.

**Both supply an ID.** A Managed Agents session needs the `id` of each resource, and `output` blocks expose them:

```hcl
output "agent_id" {
  value = anthropic_beta_agent.assistant.id
}

output "environment_id" {
  value = anthropic_beta_environment.sandbox.id
}
```

**Both block removal at first.** Running `terraform destroy` on a fresh apply stops with an error because of deletion protection. Add `deletion_protection = false` to each of the two resource blocks and run `terraform apply` to record it. A `terraform destroy` after that goes through, removing the environment and archiving the agent.